**Q: A colleague's config sets the permission mode to `'manual'` in our TypeScript Agent SDK app. I thought that mode was called `'default'`. Is that a typo?**

It isn't a typo. Version 0.3.200 of the Claude Agent SDK for TypeScript added `'manual'` as an accepted alias for the `'default'` permission mode in SDK inputs. The two names refer to the same mode, so your colleague's `'manual'` setting selects what `'default'` selects, provided the app runs 0.3.200 or later.

Real typos matter more in later releases. Version 0.3.214 made `set_permission_mode` reject unrecognized permission modes with an error instead of silently adopting them. That release also stated that the `'manual'` alias is accepted at every ingress, meaning every point where a permission mode enters the SDK.